Marta maintains a build server and is about to hand a compiled video tool to a partner firm. She wonders how much code has to go along with the binary: just the program files, or her build scripts too?

The GNU General Public License v3.0 (GPLv3) answers with the term "Corresponding Source". The anthropics/skills repository reproduces this license in `THIRD_PARTY_NOTICES.md` as the license for FFmpeg 7.0.2. For a work in object code form (any non-source form), Corresponding Source is all the source code needed to generate, install, modify and, for an executable work, run it, including scripts that control those activities. If Marta's tool is under GPLv3, her build scripts count.

Two things are excluded: the work's System Libraries, and general-purpose tools or generally available free programs that are used unmodified in those activities and are not part of the work.